A homeschool co-op's math instructor is working in a conversation that has no link to a database of academic standards. She asks whether Claude can still build her a lesson.

Anthropic's `k12-lesson-plan-creation` skill works with or without the Learning Commons Knowledge Graph, a connector that gives Claude access to academic standards across all 50 states. In Step 0 (Route), which runs silently, the skill tells Claude to check whether Knowledge Graph tools such as `find_standard_statement` are available. The result decides the path of Step 2, which grounds the lesson in standards. When connected, Claude must call the Knowledge Graph before drafting. In her case, the skill has Claude draft from best knowledge and add a footer: "Generated without the Learning Commons Knowledge Graph. Standards and misconceptions reflect general best practice."